# Code review: credentials in an `ant beta:worker poll --on-work` script

**Context.** A team runs a self-hosted Managed Agents environment, where tools execute on their own infrastructure. They use `ant beta:worker poll --on-work` to spawn a script per work item, and the script starts a container for that session. The excerpt covers only credentials, and `start_container` is the team's own shell function.

```bash
echo "starting with secret $ANTHROPIC_WORK_SECRET"
start_container \
  ANTHROPIC_WORK_SECRET="$ANTHROPIC_WORK_SECRET" \
  ANTHROPIC_ENVIRONMENT_KEY="$ANTHROPIC_ENVIRONMENT_KEY"
```

**Comment 1: nothing fills this variable.** The `ant` CLI does not set `ANTHROPIC_WORK_SECRET` for a script spawned by `--on-work`. The secret arrives in the work-item JSON on stdin, and the script has to extract it and forward it.

**Comment 2: remove the `echo`.** The work secret (`work.secret`) is the per-session credential that the worker inside the container uses, and it covers memory stores too. Never write it to a log, and hand it only to the sandbox serving that one session.

**Comment 3: drop the environment key.** `ANTHROPIC_ENVIRONMENT_KEY` grants access to all sessions in the environment, so it must stay out of a per-session container. The worker operates on the secret alone.

**Comment 4: confirm the version in the image.** Secret-only operation starts at `ant` CLI 1.32.0, Python SDK 1.5.0, TypeScript SDK 0.125.0 and Go SDK 1.72.0. If the key was added because a worker error asked for it, the fix is to inspect the installed version and the secret, and the key stays out.

Revised excerpt:

```bash
secret="$(jq -r '.secret // empty')"   # work-item JSON on stdin
start_container ANTHROPIC_WORK_SECRET="$secret"
```